**Skip reviews of Steward's own pushes**, the switch that has Code Review skip pushes from Claude Code's PR Steward, doesn't remove every billed review. A PR Steward push can still start one, for example in two situations. In the first, PR Steward pushes while a review of the pull request is queued or running. In the second, PR Steward pushes on top of a commit that someone else pushed and that Code Review hasn't finished reviewing.